The opening pair of rules in `ADDITIONAL_GUARDRAILS` defines product scope for Anthropic's Python Acme Insurance chatbot on the Claude API. Guardrail 1 restricts the assistant to insurance types that appear in the company's offerings. Guardrail 2 covers the remaining cases, telling the assistant to say politely that the company does not provide the service requested.

```text
1. Only provide information about insurance types listed in our offerings.
2. If asked about an insurance type we don't offer, politely state
that we don't provide that service.
```